**I'd love Claude to clean up my Downloads folder, but could it delete something without telling me?**

In Claude Desktop you can give Claude access to a folder on your computer, and it can then read, organize and create files there while Claude Desktop is open. By default, Claude asks you before it permanently deletes files in a folder you've connected. That safeguard has limits. It doesn't cover computer use, the feature in which Claude clicks and types in your apps directly. It also doesn't cover the files a task keeps for itself, whether those sit in the cloud or on your computer. When important files are being changed, stay close and review what Claude does.